**Achieved, under way, ahead: sorting the claims in Anthropic's N26 story**

Anthropic's customer story about N26, a European digital bank that adopted the AI assistant Claude, contains statements of three kinds. Some report what had already changed, some describe activity in progress, and some set out priorities for the future. Sorting them prevents a plan from being mistaken for a result.

**Achieved**

After N26 adopted Claude, according to Anthropic's account:

- Backlogs and manual processing time decreased significantly.
- Answers reached customers faster, and critical issues were resolved more quickly.
- Decision-making improved in accuracy and in traceability, meeting the high standards required in the highly regulated banking sector.

**Under way**

N26 and Anthropic were partnering to exchange best practices on AI development. One subject of the exchange was multi-agent approaches. Another was secure practice in highly regulated sectors, covering both Model Context Protocol (MCP) and agent-to-agent communication. The story describes this as an exchange of practices between the companies, and it gives no outcome for it.

**Ahead**

Looking forward, N26 named three key areas. The first was to scale existing automations. The second was to take on more intricate customer interactions, using advanced models and agentic capabilities to enhance customer journeys. The third was growth and engagement, which included onboarding new products and features rapidly and giving customers personalized, contextual insights.

A statement such as "N26 reduced its backlogs" therefore belongs with the reported results, while personalized customer insights belong with the areas of future focus.